**Will the keep-alive in the Zoom plugin's RTMS bot try to ping a socket that isn't open?**

No, the ping is guarded. In the Zoom plugin's RTMS (Real-Time Media Streams) bot example, `setupKeepAlive(ws)` runs an interval every `config.keepalive_interval_ms` and calls `ws.ping()` only when `ws.readyState === WebSocket.OPEN`. A pong is the reply to a ping, and each `pong` event updates `lastPongReceived` to the current time:

```javascript
keepAliveInterval = setInterval(() => {
    if (ws.readyState === WebSocket.OPEN) {
        ws.ping();
        console.log('[KEEPALIVE] Ping sent');
    }
}, config.keepalive_interval_ms);

ws.on('pong', () => {
    lastPongReceived = Date.now();
    console.log('[KEEPALIVE] Pong received');
});
```

If the socket is in any other state when the interval fires, that tick sends nothing.